Two weeks before a product release, a program manager spent her evenings merging spreadsheets from marketing, product, engineering and enablement just to learn who was blocked.

Asana's Launch Planner, one of the Asana AI Teammates built on Claude, is meant to take on that coordination layer by living inside the workflow. Arnab Bose, Chief Product Officer at Asana, explained in Anthropic's Q&A that cross-functional launches carry massive coordination overhead because several teams work toward the same date. The Launch Planner monitors progress across workstreams, flags dependencies, reports on status and proactively surfaces what needs attention. Bose said the human program manager goes from spending hours stitching together spreadsheets to reviewing a structured summary and making decisions.